A revenue operations engineer is deciding whether a plugin has tools for the AI sales agents themselves and for the channels they use, or only for looking things up. Before adding anything, she wants the exact tool names.

The Spara plugin in the Claude Marketplace lists 21 tools, and eight of them bear on her question. Four are agent tools: `create_agent_folder`, `get_agent_config`, `list_agents` and `propose_instruction_edit`. Four are channel tools: `create_channel`, `get_channel`, `list_channels` and `update_channel`. Channels matter here because Spara says its agents talk directly to buyers across chat, phone, email, and text. She can check these names against the tool list at claude.com/marketplace/plugins/spara and then use "Add to Claude" if the set fits her work.